**Checklist: the first authenticated session on Claude Managed Agents**

A vault is the Managed Agents credential store, where Anthropic holds secrets on your behalf. Work through these items before an agent calls any service that needs a login. The calls live under `client.beta` in the Claude SDK.

1. **Decide how many vaults you need.** Depending on your model, that is one vault per tenant or user, or a single shared vault. Create each with `client.beta.vaults.create(...)`.
2. **Put the secrets in.** Each one is added with `client.beta.vaults.credentials.create(...)`.
3. **Check the key on every credential.** A credential for an MCP server (a connected server that exposes tools to the agent) is filed under that server's URL. An environment-variable credential is filed under `secret_name`, the name of the variable, such as `NOTION_API_KEY`.
4. **Name the vault when you create the session.** The session-create request carries the reference:

```json
{
  "vault_ids": ["vlt_..."]
}
```

This field is what gives the session access to the vault's contents.

5. **Leave run-time handling to Anthropic.** With the vault attached, Anthropic substitutes the secrets as the session runs and renews OAuth tokens ahead of their expiry. Renewal applies to OAuth credentials stored with a `refresh` block; a token stored without one works only until it expires.
6. **Search your prompts for leftover keys.** A prototype often pastes a key into the system prompt or the opening user message to get moving. Remove it. Text in either place is kept in the session's event history, so the key persists there. Move it into a vault credential, or, where a vault credential does not fit, behind a custom tool that your own application runs with a credential it already holds.